**Which MCP fields default to JSON Schema 2020-12?**

Tool schemas returned in a Model Context Protocol (MCP) `tools/list` response, both `inputSchema` and `outputSchema`, are read as JSON Schema 2020-12 unless they declare another version. The same holds for `requestedSchema` in elicitation, and it extends to any later MCP feature that embeds JSON Schema definitions. The proposal that drew this boundary is SEP-1613 (created 2025-10-06), which names the elicitation message as the `prompts/elicit` request. It is a historical document that later protocol changes do not update.